`agent.id`, returned by `agents.create` in Claude Managed Agents, is a value to store. Agents are persistent, reusable and versioned, so one creation serves any number of later sessions. A TypeScript application passes the saved ID to each `client.beta.sessions.create` call:

```typescript
const session = await client.beta.sessions.create({
  agent: agent.id,
  environment_id: environment.id,
  async_tools: { type: "enabled" },
});
```

It does not call `client.beta.agents.create` again when a new request arrives.